The backfill loop for the Claude Compliance API Activity Feed pages toward older activities, starting from a stored cursor. It sends `after_id` when a cursor exists and omits it otherwise. Each page's `data` is stored first, and the cursor moves to `last_id` only when that value is not null. In pseudocode:

```text
cursor = stored_cursor
loop:
  if cursor is not null:
    page = GET /v1/compliance/activities?after_id={cursor}&limit=100
  else:
    page = GET /v1/compliance/activities?limit=100
  store(page.data)
  if page.last_id is not null:
    cursor = page.last_id
  if not page.has_more: break
persist(cursor)
```

The cursor is persisted once the loop has ended.